A script that raises a Claude Enterprise member's limit through `POST /v1/organizations/spend_limits` leaves that member's increase request in `pending` status, since setting a spend limit directly does not move the request forward. To grant the higher limit and close the request, an admin needs the call that writes the identical per-user spend limit row while also resolving it. In the Claude Enterprise Admin API, a public beta for Enterprise plans with usage credits enabled, that call is `POST /v1/organizations/spend_limit_increase_requests/{id}/approve`, made with a key holding `write:spend_limits`.